**No "Upload plugin" option in Claude on our Enterprise plan. Bug?**

It may well be an organization setting. On Claude Team and Enterprise plans, an Owner controls two things about plugins. The first is which plugin sources members see, and that includes which Anthropic sources the organization includes. The second is whether members are allowed to add plugins of their own.

So if you open the plugins page at claude.ai/customize/plugins, select **Add** (or **New**), and find no **Upload plugin** entry in the menu, the next step is to ask an Owner of your organization whether members can add their own plugins.